To find local results through web search, Claude benefits from knowing roughly where the person asking is. When a member of a team or organization on Anthropic's commercial products uses a feature of this kind, Claude may look at the member's IP address to work out a city or region. The result is called coarse-grained location, and this feature-related use of it can be turned off.